An associate at a private equity fund spends his days researching businesses, not individuals. Before adding a data plugin to Claude, he wants to see how much of its toolset is aimed at firms.

The Crustdata plugin's listing in the Claude marketplace names eight company tools:

```
crustdata_company_search_db_v2
crustdata_company_search_v2
crustdata_company_search_semantic
crustdata_company_search_by_technology
crustdata_company_enrich_v2
crustdata_company_identify_v2
crustdata_company_technographics
crustdata_employee_reviews
```

Four of them are search tools by name, including `crustdata_company_search_by_technology`. The other four are `crustdata_company_enrich_v2`, `crustdata_company_identify_v2`, `crustdata_company_technographics` and `crustdata_employee_reviews`. The listing says Crustdata's company search covers 60M+ companies and that company data includes industry, headcount growth, funding rounds, investors, tech stack and web traffic.